AWS commitment retirement continues when a customer migrates from Amazon Bedrock to Claude Platform on AWS. So do two other things: AWS IAM with SigV4 is still an authentication method, and AWS is still the party that issues invoices. One billing detail does shift. Charges that came through a native AWS service on Bedrock flow through AWS Marketplace on Claude Platform on AWS.